An investment committee member is tired of receiving a single forecast. She asks the research team to show what happens if things go better or worse than expected, and to explain the thinking behind each version.

Step 8 of Task 2 (Financial Modeling) in the initiating-coverage skill addresses this. The skill belongs to the equity-research plugin in Anthropic's anthropics/financial-services GitHub repository. It tells Claude to build a Scenarios tab with three scenarios that use different assumptions: Bull, Base and Bear. The tab has three parts. A scenario assumptions table sets the inputs side by side, a scenario output table shows the resulting financial metrics, and a documented rationale explains each case. Scenarios is one of the six essential tabs of the Excel model, and the skill's Step 9 quality check includes testing scenario switching.